**When I ask Claude to create a manual test case in TestDino, what is it told to sort out first, and what goes into the case?**

The target suite comes first. The TestDino plugin's testdino-manual-tests skill tells Claude to confirm or resolve the suite that the case belongs in before creating it, and the skill's preferred flow uses `list_manual_test_suites` to find that destination when needed. As for content, Claude is told to include steps, preconditions, and postconditions when the user provides them. That condition matters: the instruction covers what you supply. If you describe the setup, the actions to take, and the state that should follow, the skill directs Claude to carry all three into the new case, which is made with `create_manual_test_case`.